**Q: Which Fable and Mythos versions can return schema-matching JSON on the Claude API?**

Three Fable models and four Mythos models support structured outputs, the feature that makes Claude's response follow a JSON schema included in the request.

The Fable models are `claude-fable-5-2`, `claude-fable-5-1` and `claude-fable-5`. The Mythos models are `claude-mythos-5-2`, `claude-mythos-5-1`, `claude-mythos-5` and `claude-mythos-preview`.

Each family is covered at versions 5, 5.1 and 5.2, and Mythos adds the preview model. To use one from the Python SDK, give its ID as `model` in `client.messages.parse()`, pass a Pydantic `BaseModel` class as `output_format`, and read the result from `response.parsed_output`. A typical use is sorting feedback into categories that your code can act on.